**The `web_fetch` config in `anthropic_beta_agent`**

`tools.agent_toolset_20260401.configs.web_fetch` is the block that reports an agent's `web_fetch` tool configuration in the `anthropic_beta_agent` data source, part of the Anthropic Terraform provider (public beta) for Claude Managed Agents resources. It has six attributes, all read-only. Two are lists of strings, one is a Boolean, one is a number, and the last two have nested schemas:

```
allowed_domains     (List of String)
blocked_domains     (List of String)
enabled             (Boolean)
max_content_tokens  (Number)
permission_policy   (Attributes)
url_sources         (Attributes)
```